# Briefing: Reviewing Prompts Written for Earlier Models

**Background.** In "Best practices for prompt engineering for 2026," dated November 10, 2025, Anthropic observes that some techniques popular with earlier AI models are less necessary with models like Claude. It names two of them, XML tags and role prompting. Older documentation still shows them, and the article allows that they can be useful in specific situations. A team revisiting its prompts can check two areas against the article's advice.

**Personas.** Role prompting defines an expert persona or perspective in the query, as in "You are a financial advisor." The article says that this can be effective but that heavy-handed versions are often unnecessary with modern models. It cautions against over-constraining the role, since an overly specific one can limit how helpful the AI is. Its contrast is between "You are a world-renowned expert who only speaks in technical jargon and never makes mistakes" and "You are a helpful assistant," and it says the plainer line is often better.

**Formatting rules.** An instruction phrased as a prohibition is a candidate for rewording, because the article advises saying what the AI should do rather than what it should avoid. A line reading "Do not use markdown in your response" becomes "Your response should be composed of smoothly flowing prose paragraphs."

The look of the prompt itself deserves a check as well. According to the article, the formatting style of a prompt may influence the style of the AI's response. A prompt that asks for plain paragraphs while being written in heavy markdown should have its markdown reduced if minimal markdown is the goal.